A wine-pairing kiosk ran smoothly on Claude Sonnet 5.5 with reasoning switched off. Then two experiments broke it: one teammate copied the settings to Claude Opus 5.6, and another raised the effort to `max` for harder menus. Both got 400 errors.

The copied setting was `thinking: {type: "between_tools"}`, the Claude Sonnet 5.5 way of turning thinking off. The Claude API accepts it on that one model only, and only at effort `high` or below. Any other model rejects it, and so does Claude Sonnet 5.5 at `xhigh` or `max`.

Both experiments are fixed the same way, by omitting `thinking` from the request. The original kiosk route can keep this combination on Claude Sonnet 5.5:

```json
{"thinking": {"type": "between_tools"}, "output_config": {"effort": "high"}}
```